**Q: Newbie here. My MCP task has been sitting at `input_required` for ages. I keep polling but nothing moves. What is it waiting for?**

It's waiting for your client. In the MCP Tasks extension, `input_required` means that the server needs client input before it continues, so polling alone won't supply what it needs. Three steps do:

1. Read the `inputRequests` map in the `tasks/get` response. It holds elicitations (such as a request for user confirmation) or other server requests.
2. Present those requests to the user or the model.
3. Submit the responses via `tasks/update`, as `inputResponses` keyed to the outstanding requests.

The server acknowledges with an empty result. Resume polling with `tasks/get` until the task reaches `completed`, `failed`, or `cancelled`.